**Q: Why does my agent now need permission for a read-only git command in another repository? It only reads, and this used to go straight through.**

The location of the repository began to matter in version 0.3.325 of the Claude Agent SDK for TypeScript. From that release, read-only git commands go through the permission flow instead of being auto-approved when the repository is none of these three: the working directory's repository, an additional directory's repository, or a trusted one. Being read-only is no longer enough for a repository outside that group. The change did not cover repositories inside it. Your command was not banned either: it is sent to the permission flow for a decision, so your app should be ready to answer such requests.